Kofi is automating a nightly inventory of every tool that his team's Model Context Protocol (MCP) server offers. The server returns the list in batches, and he is stuck on the very first call: later requests need a token from an earlier reply, but at the start he has no earlier reply.

The MCP pagination flow in specification version 2026-07-28 begins without a token, which MCP calls a cursor, and then loops:

1. The client sends a list request, here `tools/list`, with no cursor.
2. The server returns a page of results plus `nextCursor`.
3. The client sends another list request with that value as `params.cursor`.
4. Steps 2 and 3 repeat.

Kofi's script collects each page as it arrives. When a response has no `nextCursor`, the client SHOULD treat that as the end of results.